The list of sandbox skills in Claude Managed Agents on Amazon Bedrock names the skills in a folder supplied for the session's sandbox, and it can be missing in two cases. The first is when the sandbox is slow to start. The second is when the `bash` settings on the session's agent change to allow the list only after the session's first model request. Without the list, the model gets only the folder's path, and it must find the skills itself.